**Separating conversation from task work in analytics data**

A business intelligence developer at a media agency maintains an internal dashboard comparing how much staff simply talk with Claude against how much they hand it longer tasks. With chat and Cowork merged, she fears the distinction is lost.

The Analytics API preserves it for the new unified Claude experience on Enterprise plans. Member, skill, and connector rows have a `chat_cowork_unified_metrics` object with two parts:

- `chat`, for chat activity
- `sessions`, for cloud sessions and the Cowork desktop app

Her comparison can read those two parts separately. For adoption trends, daily summaries add daily, weekly, and monthly active user counts for the new experience, such as `chat_cowork_unified_daily_active_user_count`. Her existing access key works, though any check against a fixed list of fields must be updated to accept the new ones.